**Q: What record does Claude for Manufacturing keep after adapting a prior model, and where does it end up?**

Each run of the procedure in `adapt-prior-model.md` records the prior model's reference and version, the new document's reference, each parameter as *from → to*, the regeneration result, both integrity lists (bodies and sketches before and after the changes), and the check that the prior model is untouched.

The destination depends on the calling skill. `design-space-explore` writes to the variant manifest, using `base_model` and a per-variant `document_ref`. Path B of `rfq-to-quote`, the route that starts from a prior part's model, writes to the geometry estimate, using `base_model_ref`, `document_ref` and `document_integrity`.